**Q: Is there a worked example anywhere of a Zoom chat bot that understands plain English instead of fixed commands?**

The Zoom plugin in Anthropic's knowledge-work-plugins GitHub repository, found under `partner-built/zoom-plugin`, includes a use case titled "AI-Powered Team Chat Bot with LLM Integration". It describes how to build a Zoom Team Chat bot that hands each user message to a large language model (LLM), either Claude or GPT, for natural language understanding.

The bot is also designed to be chained with other Zoom skills in the plugin. For example, the `zoom-team-chat` skill can receive a scheduling request and the `zoom-rest-api` skill can then create the meeting. The sample code in the use case calls Claude, though the design names both Claude and GPT as options.